Marta manages engineering at a logistics company on a Claude Team plan. Her rule is to avoid building team habits around tools that are still in preview, so months ago she set aside the idea of having Claude Code check her team's pull requests automatically. Now she wants to know whether that feature has reached a full release and whether her plan includes it.

It has, and it does. The feature is Code Review, part of Claude Code, which reviews pull requests to catch bugs before they reach production. On October 15, 2026, Anthropic announced that Code Review had left research preview and become generally available. It is offered to two kinds of organization, those on Claude Team and those on Claude Enterprise, so Marta's Team plan qualifies.